**Do Claude Code sessions in the terminal and in an IDE get different labels?**

*I need to separate Cowork, Claude Code, and the browser extension in Compliance API results.*

Read `product_surface` on each local session (a Claude Enterprise session running on a user's machine). Claude Code has a single value there, whether it runs in the terminal, Claude Desktop, or an IDE extension.

| Value | Product |
| --- | --- |
| `cowork` | Cowork in Claude Desktop on the user's machine |
| `claude_code` | Claude Code |
| `claude_science` | Claude Science |
| `claude_in_chrome` | Built-in chat in the Claude in Chrome extension |

The field is `null` when the product was not recorded. The Microsoft 365 and Google add-ins use values starting with `office_agents`. Coverage of some products is in beta.